**Design note: where an AGENTS.md behaves differently from a CLAUDE.md in Claude Code**

We are replacing `CLAUDE.md` with a shared `AGENTS.md`, which Claude Code v2.1.277 or later loads through its **Project instructions** setting, the option that selects which instruction files Claude reads. This note lists what carries over and what changes.

**What carries over.** Claude Code expands `@path` imports inside `AGENTS.md`. Patterns in `claudeMdExcludes`, the setting that skips instruction files by path or glob, apply to it as well. A subagent that starts without project instructions gets no `AGENTS.md` either.

**Difference 1: added directories.** The `--add-dir` flag adds directories to a session. While the environment variable `CLAUDE_CODE_ADDITIONAL_DIRECTORIES_CLAUDE_MD` is set, an added directory's `CLAUDE.md` loads. Its `AGENTS.md` does not. A shared library that we attach with `--add-dir` should therefore keep its `CLAUDE.md` if we want its instructions loaded.

**Difference 2: external imports.** An external import is an `@path` import of a file outside the working directory. When a `CLAUDE.md` contains one, Claude Code asks for approval as an interactive terminal session starts. When an `AGENTS.md` read through the setting contains one, no prompt appears, and the file loads only if the developer already approved external imports for that project. A teammate who never gave that approval won't get the imported content and won't be asked about it.

**Names to avoid.** We shouldn't put guidance for Claude in `AGENTS.local.md`, in `AGENTS.override.md`, or under a `.agents/` directory, since Claude Code reads none of them.